# How a Claude apps gateway behaves when a dependency fails

A Claude apps gateway keeps its state in a PostgreSQL database and authenticates people through an identity provider (IdP). Losing either one blocks new sign-ins, but the effects on developers who are already signed in differ.

## Postgres outage

The gateway process remains able to serve inference to existing sessions. It validates bearer tokens locally using the JWT secret, and refreshing a session does not involve the store. Signing in is different: the device flow and its rate-limit counters are held in Postgres, so new sign-ins fail until the database returns.

Whether signed-in developers keep working in practice is decided by the orchestrator. The readiness endpoint `/readyz` by default reports not-ready as soon as Postgres is unreachable, so all replicas fail the check together. In a deployment that routes only to ready replicas, every request then fails until recovery, including inference that the gateway could have handled. The liveness endpoint `/healthz` goes on passing for the whole outage.

Spend-limit enforcement fails open by default, which means that inference reaching the gateway proceeds without being metered. An operator who prefers blocking sets `enforcement.fail_closed_on_error: true`. The gateway then answers signed-in developers' inference with a `429` and the message `spend limit unavailable` until Postgres is back, even on replicas that still pass readiness.

## IdP outage

Existing sessions continue until they reach the `ttl_hours` session lifetime, while new logins fail. A session refresh attempted during the outage receives a try-again answer and goes through once the IdP recovers. For an IdP with frequent maintenance windows, a longer `ttl_hours` is the recommended setting.